A solo practitioner who advises on AI matters has just added a legal plugin to Claude. She has her own AI policy and an impact assessment she considers a good example, and she wonders how the tool is supposed to learn the way she works.

In the AI Governance Legal plugin from the Claude marketplace, that is the job of the `cold-start-interview` skill. It runs an interview that learns her AI governance practice, then writes the result to this file:

```
~/.claude/plugins/config/claude-for-legal/ai-governance-legal/CLAUDE.md
```

The file is written from material she already has, including her AI policy and a reference impact assessment. It makes sense for her to have those two documents at hand when she runs the interview. If she later wants to see what the interview wrote about her practice, that path is where to look.